**"Limit of 10 tunnels reached" in Claude Enterprise**

*claude.ai says "Limit of 10 tunnels reached", but we've only made eight MCP tunnels since leaving the research preview. Surely the two old preview ones don't count?*

They do count. A Claude Enterprise organization is capped at 10 MCP tunnels, and the count covers every tunnel that hasn't been archived. Each research preview tunnel in claude.ai is included in that total. Your eight newer tunnels plus two unarchived preview tunnels come to 10, which is the point where claude.ai displays that message.

Archived tunnels are left out of the count. Archiving a tunnel that you no longer use, such as one of the preview tunnels, brings the organization back under the maximum.